A TypeScript developer building a point-of-sale testing rig overrides `execute` on her desktop driver. She has typed its `name` and `input` parameters loosely and wants the real types, but can't find them beside the base class.

They live in a different module. The base class for the computer use tool, `BetaAbstractComputerToolset20260801` (beta), comes from `@anthropic-ai/sdk/helpers/beta/toolsets` in the Claude TypeScript SDK. The two types for an `execute` override come from `@anthropic-ai/sdk/resources/beta`: `name` is a `BetaComputerMemberName`, and `input` is a `BetaComputerMemberInput`.

```typescript
import type {
  BetaComputerMemberInput,
  BetaComputerMemberName
} from "@anthropic-ai/sdk/resources/beta";
```

The override has a side effect at construction. A class that overrides `execute` is treated as implementing `type`, `key`, and `hold_key`. She must therefore pass a `confirm` approval callable or switch those tools off with `configs`, or the constructor raises a configuration error.